**Checking whether a support task fits the Zoho Desk MCP connector**

The Zoho Desk MCP connector, also called the Zoho Desk MCP Server, lets AI assistants work with customer support data through natural language. Three questions help a support team compare a task with what the connector's Claude marketplace listing says it can do.

*Which data does the task involve?* The listing names four kinds that the connector can retrieve and manage: tickets, contacts, accounts, and support activities. Looking up a ticket, or finding a contact or an account, falls within that description.

*Does the task create or change a record?* The listing states: "With the required permissions, it can create, update, assign, and manage support tickets and related records." The condition at the start of that sentence governs all four actions. A team that wants an assistant to open a new ticket, revise an existing one, or assign one needs those permissions in place. The same condition covers records related to tickets.

*Will the request be made in ordinary words?* Natural language is how the listing describes the interaction, both for accessing support data and for managing it.

When a task passes these checks, the place to start is claude.com/marketplace/plugins/zohodesk. That page is the Zoho Desk listing, and its "Add to Claude" option opens in a new tab.